When two of a Claude Enterprise member's custom roles set different default models for Claude Code, the most capable one wins. Any role default also takes precedence over the default set for the whole organization. The `/model` picker's label doesn't distinguish where the winning model came from: in Claude Code v2.1.196 or later, the Default row shows the model's name and is marked Org default in both cases.